A while-loop with a sleep in it keeps the Idira token fresh for a tutoring marketplace's lesson-recap service, and the developer would like to delete it.

spiffe-helper does that job for Workload Identity Federation with the Claude API. It fetches a JWT-SVID (the short-lived identity token) from the Idira Secure Workload Access (SWA) Agent, writes it to a file and replaces it before expiry. On a VM or bare-metal host, `helper.conf` is:

```text
agent_address = "/run/swa-agent/api.sock"
cert_dir      = "/run/swa-agent/anthropic"
daemon_mode   = true

jwt_svids = [{
    jwt_audience       = "https://api.anthropic.com"
    jwt_svid_file_name = "token"
}]
```

`spiffe-helper -config helper.conf` runs as the workload's own user, through a system service. On Kubernetes it is a sidecar container with `helper.conf` mounted in its working directory, for example from a ConfigMap, and `agent_address` is `/tmp/swa-agent/public/api.sock`.

Afterward, confirm that the workload can read `token` in `cert_dir`. No other process should be able to, since any reader can call the Claude API as the workload.